A freelance web developer has heard that her coding assistant can split off helpers to handle side jobs, but she doesn't know when that pays off or how to ask for it. She wants one practical explanation rather than a reference manual.

Anthropic published an article for this purpose on April 7, 2026, titled "How and when to use subagents in Claude Code." A subagent is an isolated Claude instance with its own context window that takes a task, does the work and returns only the result. The article is a practical guide covering when Claude Code subagents help, how to direct them, the signals that delegation is worth it, and when the overhead isn't worth it. It is listed on claude.com with a reading time of 17 minutes.